A sales rep who wants to know who someone is, what the owner of an email address does, or whether a person is a warm lead is asking a contact-level question. Phrasings such as "who is [name]", "look up [email]", "research [contact]", "is [name] a warm lead" or "what does [email] do" call for research on one individual from Common Room data, even when that individual has not been added to the workspace. In Anthropic's knowledge-work-plugins GitHub repository, the partner-built Common Room plugin handles these requests with a skill named contact-research.